Knowing that a model supports one version of an Anthropic-provided tool doesn't establish that it supports another version, or a different tool: on the Claude API, the set of supported models depends on both the tool and its version. For web search and code execution, an application can find out programmatically whether a given model accepts the tool by using the Models API.